**An empty `components` list does not mean a plugin declares nothing**

A plugin version returned by the Plugins API for Claude Enterprise organizations can show an empty `components` list and still be classed as `privileged`, or even as `remote` if another declaration makes it so. Four kinds of declaration never appear in that list: monitors, LSP servers, workflows, and app settings. The field that covers them is `reach`, the single-value summary computed from all of the version's declarations.